# Request State in MCP Multi Round-Trip Requests

SEP-2322, "Multi Round-Trip Requests," is a Model Context Protocol (MCP) proposal created on 2026-02-03. It has Final status and is kept as a historical record of the accepted design, so the current MCP specification governs wherever the protocol has changed since.

The proposal addresses a server that cannot finish a client's request, such as a tool call, in one exchange. For ephemeral tools, which accumulate no state on the server side, the server returns an incomplete response and the client retries the request. A field named `requestState` links the attempts, so one logical request can span several round trips while the server stores nothing between them.

The field is an opaque string that only the server understands. Plain JSON, base64-encoded JSON, an encrypted JWT and serialized binary are all acceptable encodings, and in every case the server MUST validate the value when a client returns it.

Two main use cases are named.

**Rolling upgrades.** An old server version asks for "github_login" and "google_login", but the retry lands on a newer version that wants "microsoft_login" in place of "google_login". The newer instance answers with a second incomplete response that requests only "microsoft_login" and stores the "github_login" answer in `requestState`. The user therefore supplies the GitHub information once.

**Load shedding.** An instance that is too heavily loaded wants to hand off a tool call on which it has already done significant work. It sends an incomplete response holding its accumulated state in `requestState` and omits `inputRequests`. The client retries with that state attached, and the instance chosen by the load balancer continues the computation from that point instead of starting over.